An office manager tests a skill that fills in PDF forms. The output makes statements about the form, and she wants to know whether anything checked them and whether any shortcuts were taken along the way.

Two fields of `grading.json`, the grader agent's output in the skill-creator plugin from anthropics/claude-plugins-official, cover this. `claims` lists claims extracted from the output and verified, each with `claim`, `type` (for example "factual"), `verified` and `evidence`. `user_notes_summary` holds issues flagged by the executor in three lists: `uncertainties`, `needs_review` and `workarounds`. The schema's sample shows both:

```json
"claims": [
  {
    "claim": "The form has 12 fillable fields",
    "type": "factual",
    "verified": true,
    "evidence": "Counted 12 fields in field_info.json"
  }
],
"user_notes_summary": {
  "uncertainties": ["Used 2023 data, may be stale"],
  "needs_review": [],
  "workarounds": ["Fell back to text overlay for non-fillable fields"]
}
```